**Two sign-in roadblocks, two different owners**

Connecting Claude to a brewery's tasting-notes writer, a developer hits two messages in one afternoon. One of them he can clear himself, and the other needs someone else.

The first appears after he follows the emailed setup link for Claude Models on Google Cloud (Anthropic managed): "Signed in as a different account." He clicks **Log out and continue**, then uses the contact email address that he entered while setting up the Anthropic organization.

The second appears on a Google page: "Access blocked." The fix for this one belongs to the brewery's Google Workspace or Cloud Identity administrator, who has to allow the Claude Console in Google Workspace. He sends that administrator a request naming the Claude Console and quoting the message.